Two kinds of customers hit a wall when they try to pull Claude Code metrics programmatically. A solo user with an individual Claude Console account has no way to create an Admin API key until an organization has been set up at `platform.claude.com/settings/organization`, the Organization settings page. An organization on the claude.ai Team plan is blocked for a different reason: the Admin API isn't offered to it. Both limits apply to the Claude Code Analytics API because its endpoints belong to the Admin API.